Failed tasks, not average ones, determine what a cheap Claude model ends up costing. A team that tests three models on a handful of ordinary bug fixes will see similar results from each and will likely pick the lowest-priced one. That test never reaches the cases where the cheap model breaks down. Selecting the most difficult 10% of the workload as the comparison set exposes those cases, an approach known as pricing the tail rather than the median.